A used-bookstore chain prices trade-ins with a Python worker and shows blurbs through a TypeScript storefront. Both currently paste together long Google Cloud URLs and attach access tokens by hand, and the two copies have drifted apart.

`AnthropicGoogleCloud` replaces that plumbing. It is the SDK client for Claude Models on Google Cloud (Anthropic managed), and it is in beta. The client resolves your Google credentials and builds the base URL from the project, location, and workspace ID. Python and TypeScript share the client name but install different packages.

Python:

```bash
pip install -U "anthropic[google_cloud]"
```

TypeScript:

```bash
npm install @anthropic-ai/google-cloud-sdk
```

The project and workspace can come from `ANTHROPIC_GOOGLE_CLOUD_PROJECT` and `ANTHROPIC_GOOGLE_CLOUD_WORKSPACE_ID`. The calling identity still needs `roles/claude.user` on the project and Application Default Credentials.